**Template for listing several scripts in an Agent Skill?**

Add a "Utility scripts" section to the Agent Skill's instructions. Give each bundled script an entry with its name, a one-line purpose, the exact command and, where it produces output, the output format. Here is an entry for a script that pulls form fields from a PDF:

````markdown
## Utility scripts

**analyze_form.py**: Extract all form fields from PDF

```bash
python scripts/analyze_form.py input.pdf > fields.json
```

Output format:
```json
{
  "field_name": {"type": "text", "x": 100, "y": 200},
  "signature": {"type": "sig", "x": 150, "y": 500}
}
```
````

From this entry, Claude learns what `analyze_form.py` is for, how to invoke it and what shape `fields.json` will have. Further scripts go under the same heading, each with its purpose and command.